Launch review for a fitness-coaching app on Claude Fable 5.2 raises one question: when the app's code accidentally alters an earlier turn, should the request fail or carry on? An alteration like that invalidates the `thinking` blocks that come after it.

The `prefix_mismatch_behavior` setting decides the outcome. With `"error"`, the default, the request returns a 400 error. That choice suits code in which a mismatch can only mean a bug. With `"drop_block"`, sent alongside the `thinking-binding-controls-2026-08-01` beta header, the API removes the affected blocks and continues without that reasoning. Because dropping blocks can raise output tokens, `"drop_block"` serves only as a stopgap while the history edits are being fixed.

Each choice needs monitoring: the team watches the 400 errors under `"error"`, or the `input_transformations` entries under `"drop_block"`.